**Integration Notes: Steering Events for a Firm's Event Bus**

A firm that runs the Claude Managed Agent templates from Anthropic's anthropics/financial-services repository directs each agent with a steering event, a text pattern with placeholders. These notes cover four templates and the rule for passing work between agents.

The first pattern is `Briefing pack for <client-id>, meeting <event-id>`. It goes to `meeting-prep-agent`, the wealth-management template that readies a briefing pack ahead of every client meeting. Of its leaf workers (subagents), profiler and news-reader lack the `Write` tool and pack-writer has it.

A trade date and a list of classes fill `Reconcile GL vs subledger, trade date <D>, classes: <list>`, which steers `gl-reconciler` in the financial-analysis vertical. That agent finds breaks, traces their root cause and routes them for sign-off. Resolver is its only worker with `Write`, and the others are reader and critic.

Private equity has two patterns. `Review portco valuations for fund <X> as of <date>` steers `valuation-reviewer`, which ingests GP (general partner) packages, runs valuation and stages LP (limited partner) reporting through package-reader, valuation-runner and publisher. `Tie out statement batch <id> against <fund> NAV pack` steers `statement-auditor`, which audits LP statements before distribution through statement-reader, reconciler and flagger. Publisher and flagger are the respective `Write` holders.

Steering events also carry handoffs, since named agents never call one another directly. When an agent puts a `handoff_request` in its output, `scripts/orchestrate.py` or the firm's Temporal, Airflow or Guidewire event bus routes it to the target session as a new steering event. The reference script schema-validates payloads, hard-allowlists targets and describes its threat model in a header comment.